**Is there a direct link to the Claude iOS app?**

*I'm putting together setup notes for some colleagues and would rather give them a link than tell them to go hunting through App Store search. Does one exist?*

Yes. The App Store listing for Claude for iOS is at https://apps.apple.com/us/app/claude/id6473753684. Opening that address takes them to the listing without searching, and from there they select "Get" to begin the download. The alternative route is to open the App Store and search for "Claude by Anthropic", which leads to the same app. Their devices will need iOS 18.0 or above, or iPadOS 18.0 or above on an iPad.